**Sign in with your organization**

**Sign in with your organization** is the Claude Desktop option that starts a Claude for Government sign-in. A Claude app such as Claude Desktop is one supported starting point, and the web portal in a browser is the other. From either one, Claude for Government sends the person on to the agency's identity provider. Launching from the application's tile in the provider's app portal, such as Microsoft My Apps, is not supported, and neither is a sign-in test run from the provider's admin console.